**Why task handles are not available in every MCP client**

Returning a durable handle for slow work is an add-on to the core Model Context Protocol specification, so support for it differs from one host client to another. It takes effect only when client and server have each explicitly opted in, which they do through MCP's standard extension negotiation mechanism. The add-on is called MCP Tasks, and its specification lives on GitHub at modelcontextprotocol/ext-tasks.